**Anthropic's Privacy Center**

The Privacy Center is the resource that Anthropic, the company behind Claude, provides for learning about its privacy practices. When the Claude Help Center answers the question "Where can I learn more about Anthropic's Privacy practices?", it directs readers to the Privacy Center for more information. Someone who uses an Anthropic product and wants to read about how the company approaches privacy should visit the Privacy Center.